**Upserting a Salesforce record without accidental creation**

When a Salesforce record should be updated by its external ID and never inserted, the request carries `?updateOnly=true`:

```
PATCH /sobjects/{type}/{extField}/{extValue}?updateOnly=true
```

Without that parameter the `PATCH` is an upsert, returning `201` if it created a record or `200` if it updated one, with `"created"` in the response body. A `300` status together with the matching records means the external ID is not unique. The same path also accepts `GET` for reading and `DELETE` for deleting. This is the external ID endpoint described in the Salesforce plugin's API reference in Anthropic's claude-tag-plugins repository.